**Protecting records when nobody signs in**

A food truck takes pickup orders through Claude, and customers have no accounts. Its owner, Andre, wrote the MCP (Model Context Protocol) server himself and numbered the orders 1, 2, 3. A friend points out that trying the next number would open a stranger's order.

Those numbers are handles, the IDs an MCP server gives Claude so later tool calls can find a record. When people don't have their own accounts, anyone who has a handle can use it. Two measures apply: generate handles that are hard to guess, and set a time limit on them. In Python, `uuid.uuid4()` produces a hard-to-guess value:

```python
import uuid

order_id = str(uuid.uuid4())
```

Andre should also put the time limit in the description of the tool that returns the `order_id`, so Claude can tell customers how long they have.